**My Claude Code mod draws its pane fine in the terminal, but in the Desktop app and VS Code I see nothing. Did the whole mod fail to load there?**

Probably not. A Claude Code mod whose drawing works in the terminal but is missing in the Desktop app or VS Code has one of two problems. The first is that the app doesn't draw the render site (the place in the interface your `ui.render` hook draws into) or one of the elements in your tree. The second is that you're in a session where the VS Code extension draws nothing for mods at all. In both cases the mod's other hooks still run, and only the drawing is missing. Look up your site in the render sites table and your elements in the elements table, then check your VS Code extension version.